Selecting a Claude model on Amazon Bedrock's `bedrock-mantle` endpoint requires an ID that begins with the provider's name. For Claude Opus 5.5 the string is `anthropic.claude-opus-5-5`, and for Claude Sonnet 5 it is `anthropic.claude-sonnet-5`. The shared leading part, `anthropic.` with its dot, is called the provider prefix. A Python call passes the full prefixed ID as `model`.

```python
from anthropic import AnthropicBedrockMantle

client = AnthropicBedrockMantle(aws_region="us-east-1")

message = client.messages.create(
    model="anthropic.claude-opus-5-5",
    max_tokens=1024,
    messages=[{"role": "user", "content": "Hello, Claude"}],
)
```